A manual published online as a PDF can be read by Claude from its link: the Claude API brings it back as base64-encoded data and treats it like a directly attached PDF document. An ordinary webpage is read too, with the API pulling in its full text content. A site that relies on JavaScript for dynamic rendering currently cannot be read this way. The Claude Platform feature with these abilities and this limit is the web fetch tool.